**No memory store yet, only old sessions. Can I still dream?**

*I'm new to Claude Managed Agents. My agent has run a bunch of sessions without any memory store, and I'd love to get the lessons out of those transcripts. Do I just skip the store input?*

Keep the input and give it an empty store. A dream (research preview on the Claude API) takes a pre-existing memory store along with 1 to 100 sessions. When transcripts are all you have, create an empty memory store first, then pass it as the `memory_store` input next to your sessions. Claude mines the transcripts for patterns and insights and writes to a separate output store.